Dynatrace-for-AI + dtctl is the replacement named for local development in the Claude marketplace listing of the Dynatrace MCP Server, a package that is deprecated and no longer maintained. The listing tells users who work locally to migrate to it, and gives VS Code, Cursor, Claude Code and IntelliJ as examples of local development, in a list that is left open-ended. The link provided for the migration is https://github.com/Dynatrace/dynatrace-for-ai/.